**Does US-only processing cost extra on Claude Models on Google Cloud (Anthropic managed)? I assume I get it by switching the location to a US region.**

It costs extra, and location is the wrong setting. On Claude Models on Google Cloud (Anthropic managed), `ANTHROPIC_GOOGLE_CLOUD_LOCATION` defaults to `global` and should stay there. You request US-only inference by setting `inference_geo` on each request:

```json
"inference_geo": "us"
```

The price multiplier for US-only inference is 1.1x, the same as on the Claude API. That match concerns the multiplier only. Don't assume the Claude API's first-party per-token prices are the base it applies to, and confirm this platform's prices separately before estimating costs.